"Ranking three causes is useful; naming the five-minute check that eliminates two of them is what shortens MTTR." MTTR is mean time to repair, and the line explains why each candidate cause in the Claude for Manufacturing breakdown-diagnosis skill comes with the cheapest, fastest test that separates it from the next candidate on the list. Candidates are ordered by likelihood, and besides the test each one states its supporting evidence, the expected fix and the repair path.